**Attaching a per-request credential in Sandbox Runtime's proxy**

When the decider behind Anthropic Sandbox Runtime's proxy supplies a credential for a single request, the client's own credential headers are cleared first. That covers `cookie`, `x-api-key`, `authorization` and `proxy-authorization`, however the client spelled them. The supplied value must be printable ASCII, free of spaces, and between 1 and 8 KiB long. It has to be paired with a class name, because sending one without the other is not permitted. The class goes in `cred` and the value in `credential`, both fields of an `srt-proxy` allow verdict.